**Q: Claude Opus 5.5 costs more and runs slower than I'd like. I tried disabling thinking and got a 400. What should I turn down instead?**

Turn down effort. In the Claude API, `thinking` only governs whether Claude reasons in thinking blocks, and Claude Opus 5.5 rejects `"disabled"`. Effort, set at `output_config.effort`, governs how much work goes into the entire response. Lowering it shrinks everything, thinking included, which reduces cost and latency:

```json
{
  "model": "claude-opus-5-5",
  "output_config": {"effort": "low"}
}
```

The same control works in the other direction. When you want Claude to think more often or more deeply, raise effort first, and then steer thinking through the wording of your prompt.